**Q: I built a stripped-down Claude Managed Agents agent with no tools enabled, then attached a memory store. Is attaching enough for it to use the memory?**

Attaching isn't enough. The store (a beta feature) is mounted as a directory in the session's sandbox, and the agent reads and writes it with the same file tools it uses everywhere else. Those come from the standard agent toolset, so enable that toolset when you create the agent.

Once it's on, you can confirm memory use in the session's event stream: each read or write arrives as an ordinary `agent.tool_use` event and `agent.tool_result` event for whichever tool touched the mount. Amazon Bedrock works differently, because there the agent reaches a store through memory tools that the service runs.